Six TikTok advertising jobs map to six skill names. Auditing an account is tiktok-account-audit, planning a campaign is tiktok-campaign-build, and spotting worn-out ads is tiktok-creative-fatigue. Checking that TikTok hears about sales and leads is tiktok-pixel-events-check, writing up performance is tiktok-results-recap, and finding spend that does not pay back is tiktok-wasted-spend. All six belong to the Claude marketplace plugin TikTok Ads Skills by PaidSync.ai.